**What the effort level exchanges**

Effort trades intelligence for latency and cost inside a single Claude model, so a developer on the Claude Platform can adjust that balance with no model switch. It counts as a tradeoff, because lowering it can cost quality. On Anthropic's internal coding benchmark of 134 repository tasks, run October 21 to 23, 2026 on Claude Managed Agents, Claude Opus 5.5 passed 72.1% of attempts at $4.78 USD each at `medium`, its default. At `low`, it passed 63.0% at $1.84 USD each.